**Beyond the core primitives: optional MCP server capabilities**

The `mcp-server-dev` plugin in the GitHub repository anthropics/claude-plugins-official includes a skill called `build-mcp-server`, the entry point for designing an MCP server. One of its reference files, `server-capabilities.md`, surveys the features that lie beyond the three core primitives: `instructions`, sampling, roots, logging, progress, cancellation and completion. It describes most of them as optional and a few as near-free wins, and it does not value them equally.

At the top sits `instructions`, a single line of configuration whose text lands directly in Claude's system prompt. It holds tool-use hints that do not fit in the description of any individual tool. The reference calls it "the highest-leverage one-liner in the spec" and says that if Claude keeps misusing a server's tools, the fix belongs there.

Completion, by contrast, is rated low priority unless a server's prompts have many valid values. It supplies autocomplete for the arguments of registered prompts or resource templates. In TypeScript, an argument in the `argsSchema` of `registerPrompt` is wrapped as `completable(z.string(), async (partial) => ...)`, and the callback returns the values that match.

Other features matter most for a particular kind of deployment. Logging is structured and level-aware, and the reference considers it better than stderr for remote servers because the client can filter by level. The server declares `logging: {}`, the client has nothing to support, and stderr is the fallback. Roots let a server ask the host which directories the user approved, so that no root directory is hardcoded. They are particularly relevant for MCPB local servers, which are local stdio servers packaged with their runtime. Roots depend on the client supporting `roots: {}`; without that, the server falls back to a config environment variable.